An IT administrator who owns his company's Claude Enterprise organization has been handed an edited ZIP file by the regulatory team, who want help drafting trial protocols. He wants to know which settings to check before uploading anything.

The file is `clinical-trial-protocol-skill`, the Clinical Trial Protocol Draft Generation demo skill. For organization owners on Team and Enterprise plans, the check in Claude.ai goes like this:

1. Open Organization settings.
2. Search for "Skills" and click the first result.
3. Confirm that the switch for skills and the switch for code execution are both turned on.

One switch alone is not enough; both should be on. After that, he opens the organization's skills and plugins, selects the add button at the top, and uploads the zip file. The sample skill should already have been reviewed and adjusted to the organization's workflows.